A logistics company's assistant reaches the warehouse system through a Model Context Protocol (MCP) server. Tomás, who maintains it, wrote a home-made loop that calls a status tool again and again to notice when a shipment changes. He wants a shared, official way to hear about such changes.

MCP Events is the official extension built for this. It covers subscriptions to events in upstream systems, meaning systems behind the server such as the warehouse software, and events can be received by polling, push or webhook. The extension lives in the `modelcontextprotocol/ext-events` repository.

Tomás should plan around its maturity. Events is in Beta, where real usage is welcome and breaking changes are documented and expected to be rare. Whether it is headed for Stable or for the core specification is not yet stated. It stays disabled until a developer explicitly opts in.